The Enterprise Plan settings and the Team Plan settings let an administrator disable the use of location data to enhance Claude product features like web search. The control covers only this optional, feature-related use. Anthropic also infers coarse-grained location at the country/region level for security and anti-abuse, and that inference is mandatory, so it continues after an administrator changes the setting.